**Where does Claude get fonts when it uses the canvas-design skill, and how is it supposed to use them?**

Anthropic's canvas-design skill tells Claude to search the `./canvas-fonts` directory and to use different fonts when writing text. Claude is also told to download and use whatever fonts are needed to realize the piece. Beyond sourcing, the skill asks for creativity in making typography an actual part of the art. For abstract work the instruction is specific: "bring the font onto the canvas, not typeset digitally." All font use must be design-forward and put visual communication first.